Platform availability settles a design choice for long-running Claude API agents that want the server to summarize their history and carry on. One variant is tied to a token threshold, and the other runs on demand. If the target platform has the second, that is the one Anthropic's docs favor. It is called on-demand compaction, and the Compaction page in the documentation gives its status and supported platforms.